**I'm new to incident planning. What if the attack takes out the very tools we'd use to respond?**

Anthropic's post "Seven security projects for defenders to start now" (December 18, 2026) tells teams to plan for that loss. Set up out-of-band communications, break-glass accounts for emergency access, and offline copies of runbooks and contact lists. Arrange retainers with an incident response firm and with outside counsel, and know your notification deadlines. The post adds two steps for teams whose response includes AI: confirm that the AI is approved for incident data, and apply now for Defense Access in Anthropic's Cyber Verification Program.